Rillet, the agentic ERP on Claude Marketplace, allows Claude to take action as well as answer questions. Its listing names three actions a user can perform directly through Claude: creating invoices, recording payments and amending contracts. These actions take place within existing permissions and controls.